**Text extraction up front, form filling on request**

Pulling text from a PDF takes only a few lines of pdfplumber code, and in one of Anthropic's example Agent Skills those lines sit directly in `SKILL.md`, the main instruction file, under "Quick start". Form filling, the method reference and usage patterns live in three separate files that Claude leaves unloaded until a task needs them. The Skill is named `pdf-processing`, and its layout is the high-level guide with references pattern.

```markdown
## Advanced features

**Form filling**: See [FORMS.md](FORMS.md) for complete guide
**API reference**: See [REFERENCE.md](REFERENCE.md) for all methods
**Examples**: See [EXAMPLES.md](EXAMPLES.md) for common patterns
```